Two input messages in a row from the same side of the conversation end up as one turn in the beta Claude Messages API. In the example below, the pair of entries is combined into a single `user` turn, and back-to-back `assistant` entries are merged in the same way. Alternating `user` and `assistant` turns are the pattern that Claude models are trained on, and those turns are supplied through the `messages` parameter.

```json
[
  {"role": "user", "content": "Hello there."},
  {"role": "user", "content": "Can you explain LLMs in plain English?"}
]
```